**Q: With plugin names masked as `third-party` in our Claude Code telemetry, can I still tell company-enabled plugins from the rest?**

Yes, read `plugin.scope`. In Claude Code's OpenTelemetry plugin loaded event, that field still reports where the plugin came from, even when `plugin.name` and `marketplace.name` are replaced by the string `third-party`.

Two example values: `org` marks a plugin that your managed settings enable, and `user-local` marks any other third-party plugin. Those two are examples and not the full list of values. The scope tells you the origin but not which plugin it is. For the actual names of community and third-party plugins, set `OTEL_LOG_TOOL_DETAILS=1`.